A pulmonologist has described her trial's goals on one page and its measurements several pages later. A co-investigator cannot tell which measurement answers which question, or why each was picked.

Section 3 Objectives and Endpoints of the clinical-trial-protocol skill's FDA clinical protocol template (anthropics/healthcare) puts all of this in one table. It calls for a description of the objectives, the endpoints and a justification for selecting those endpoints, under these headings:

```
| OBJECTIVES | ENDPOINTS | JUSTIFICATION FOR ENDPOINTS |
```

The table has rows headed Primary and Secondary. The template says this format clearly articulates how the selected primary and secondary endpoints are linked to achieving the primary and secondary objectives, and explains why the endpoints were chosen. She places each measurement beside the goal it serves and briefly writes the reason in the third column.